Each SDK offers a way to check why a vault's OAuth credential (type `mcp_oauth`) failed to refresh in the Claude Managed Agents beta, written in that language's style. C# uses capitalized names: `client.Beta.Vaults.Credentials.McpOAuthValidate(...)`. Rust chains method calls and ends in snake case: `client.beta().vaults().credentials().mcp_oauth_validate(...)`. Java has the same chain as Rust but ends in camel case: `client.beta().vaults().credentials().mcpOAuthValidate(...)`. PHP reaches the method through arrows: `$client->beta->vaults->credentials->mcpOAuthValidate(...)`.